**Does Claude tell me before it starts charging usage credits?**

*I'm on Pro and just turned on usage credits. Will it quietly start billing me, or do I get a heads-up first?*

You get a heads-up. On a paid Claude plan (Pro, Max, or Ultra), a notification appears when you're approaching your session limit or one of your weekly limits. Usage credits, the pay-as-you-go balance billed at standard API rates, take over only once one of those included limits is fully used. The limits that can trigger the warning depend on your plan: most paid plans have a five-hour session limit plus a weekly limit, Max and Ultra add a separate weekly limit for Fable, and verified Ultra accounts have no five-hour limit.